**Test & launch** is a step in the developer portal where authors submit MCP connectors to the Claude directory. At this step the portal asks the author to confirm that testing is complete, meaning that every tool the server exposes has been exercised through the MCP Inspector and also as a custom connector in Claude. Because the step asks about work already done, the author should finish both rounds of testing before opening the portal.